**How do I read what the Claude OAuth revocation endpoint sends back?**

Look at `revoked_connection_ids` in the response from `https://auth.claude.com/v1/oauth/revoke`. It names the sign-in connection (the lasting link between your app and a user's Claude account) that ended:

```json
{
  "revoked_connection_ids": ["ocon_01HV9Z"]
}
```

An empty list means the request unlinked nothing. The connection might have ended earlier, or the token you sent might not meet the sign-in revocation rules, in which case the link could still be active. If that's possible, unlink the user in the Claude Console or have them unlink your app on claude.ai. Signing in with Claude is in beta, so endpoints and behavior can change.